**What a progress dashboard can't display**

A dashboard built on a Claude Managed Agents session (beta) won't be able to show what each thread returned to the program that coordinates it, nor the agent's tool calls for starting and managing runs. The program's code isn't visible either, but asking the agent for it is an option. That coordinating program, which the agent writes to run other agents and combine their output, is called the workflow.